**Getting a local working copy ready to change the base action**

A working development copy needs three things: a clone of a personal fork, installed dependencies and an API key in the environment. After forking on GitHub, the contributor clones the fork with `git clone https://github.com/your-username/claude-code-base-action.git`. Dependencies come next, through `bun install`. The Anthropic key is then set with `export ANTHROPIC_API_KEY="your-api-key-here"`. This sequence is the setup that the contributing guide of Claude Code Base Action describes, in the anthropics/claude-code-action repository. That action runs Claude Code in GitHub Actions workflows.